Among the financial issue types that TRES Finance returns for problems detected in cost basis calculation, the tres-cost-basis skill (TRES Finance plugin for Claude Code) lists these four:

- `result_was_rounded`: minor rounding occurred during calculation; low severity.
- `ignored`: a sub-transaction was skipped, for example an internal transfer to the same account.
- `no_opposite_tx`: an internal transfer has no matching counterpart.
- `circular_internal_sbxs`: there is a circular dependency in internal transfer matching.